**We're evaluating a computer-use agent built on Claude. Will the screenshots show up in the claude-api skill's eval report?**

That depends on the report builder. The full viewer (`build-report.mjs`) has prebuilt rendering for artifacts: computer-use screenshots, input PDFs and images, generated HTML, SVG and plots, and files the model wrote. Your runner only fills the attachment slot. The lite report (`build-report-lite.mjs`) renders none of these. It links the trace file, and you open the referenced paths yourself. Since either builder may end up running, keep every attachment's `ref` relative to the flow root, the `.claude/hillclimb/<flow>/` directory that holds the eval's results:

```json
{"kind":"image","ref":"baseline/out/case_7.png"}
```